`anthropic-version` is the request header to edit when an integration that has no SDK moves to Claude API version `2026-10-21`. Giving the header the value `2026-10-21` switches the request to that version. This cURL call to the Messages API endpoint sends it alongside the API key and content type headers:

```bash
curl https://api.anthropic.com/v1/messages \
  -H "x-api-key: $ANTHROPIC_API_KEY" \
  -H "anthropic-version: 2026-10-21" \
  -H "content-type: application/json" \
  -d '{
    "model": "claude-opus-5-6",
    "max_tokens": 1024,
    "messages": [{"role": "user", "content": "Hello, Claude"}]
  }'
```